A consultant named Tomás is preparing a short briefing for a client's engineers and needs to list exactly what Anthropic's helper for building Claude agent applications adds to their toolbox.

The list for the Agent SDK Development Plugin has three items. There is one command, `/new-sdk-app`, which creates a new Claude Agent SDK application interactively. There are also two verifier agents, meaning agents that check an application for correct setup and best practices. `agent-sdk-verifier-py` handles Python applications, and `agent-sdk-verifier-ts` handles TypeScript applications. The two are separate, and their checks differ: the Python verifier looks at files such as `requirements.txt` and `pyproject.toml`, while the TypeScript verifier looks at `tsconfig.json`, type safety and imports. Tomás can tell the engineers that one command creates projects and the verifier matching their language checks them.